**A way out when the browser step stalls**

Testers of Ingrid's desktop assistant, an MCP client, keep filing the same complaint. A server sends them to a web page to sign in to a project tracker, they close the tab or finish late, and the assistant offers them nothing to click.

The server is using URL mode elicitation, the Model Context Protocol feature (specification 2026-07-28) that directs users to an external URL. Because that interaction occurs out of band, the client is not directly informed of the outcome. The specification says clients SHOULD provide manual controls that let the user retry or cancel the original request, or otherwise resume interacting with the client.

Ingrid adds a Retry button and a Cancel button. On a retry, the server checks whether the sign-in completed and returns either the final result or another `InputRequiredResult`, which asks for input again. URL mode may change in future revisions.